One `async_tools` value on a Claude Managed Agents session governs several threads at once. The primary thread, the subagents and the threads of workflow runs all follow it, so when it is enabled they can keep working while tool calls run. Calls from these threads that are waiting show up on the session stream as they come. Two kinds of thread fall outside the setting: an advisor's thread and an outcome evaluation's thread.